Claude Tag answers data questions inside the Slack thread where they are asked. It handles them in three ways. It can query a data warehouse, the database that holds a team's analytics tables, and post a chart. It can post metric reports on a schedule. It can also build charts from the Slack channel's own history, with no warehouse involved. Warehouse queries require a data warehouse connection on the channel, while charts drawn from channel history require no connection.